A contributor with a small, technically breaking change should explain the compatibility impact in the pull request rather than ask for a breaking release, because such releases are rare and a maintainer decides on them. An option being retired before that point continues to work, carries the language's deprecation marker, and disappears at the next breaking release. It throws or otherwise fails when passed only if honoring the old behavior is entirely impossible. This guidance is in the `CLAUDE.md` of `anthropic-sdk-typescript`.